On Claude Code v2.0.15 through v2.1.75, a plugin manifest (`plugin.json`) is rejected with an `Unrecognized key` error when it contains the `engines` field, and leaving that field out keeps the plugin working there. The field exists to state a plugin's supported Claude Code versions as a semver range, written as `"engines": { "claude-code": ">=2.1.400" }`. Using it needs Claude Code v2.1.323 or a later release.